Before retiring a Slack channel used by a podcast network's editors, an engineer reads the channel's Terraform file and concludes that version control holds everything needed to rebuild it later.

The file doesn't show the whole picture. Removing a channel from Claude Tag, which governs Claude's behavior in Slack, also deletes configuration that Terraform doesn't show. The channel's list of plugins is one example. Since the removal can't be undone, the engineer should check the channel in claude.ai first and note anything worth recreating.

That check comes just before the second of the two applies that Anthropic's Terraform provider requires. The first turns off deletion protection. After the check and any transcript export, the engineer deletes the `anthropic_beta_claude_tag_slack_channel` block and runs `terraform apply` again. These resources call the Claude Tag API, a beta limited to Claude Enterprise organizations.